Jonas coordinates releases for a game studio that tracks its work in Asana. He would like slash commands in Claude Code that use Asana directly, bundled as one plugin.

The plugin-dev plugin's README walks through this as its external-services use case:

```
1. "Add Asana MCP server with OAuth"
   → mcp-integration skill covers SSE servers

2. "Use Asana tools in my commands"
   → mcp-integration tool-usage reference

3. "Structure my plugin with commands and MCP"
   → plugin-structure skill provides patterns
```

An MCP server is a Model Context Protocol server, and mcp-integration is the skill for integrating one. Two of Jonas's three steps stay within that skill: its coverage of SSE servers handles the Asana connection with OAuth, and its tool-usage reference handles calling Asana tools in commands. The plugin-structure skill then supplies patterns for holding commands and MCP together.